**Q: I'm defining a type for the success response of Claude's marketplace archive validation. What top-level fields does it have?**

A 200 response from Validate Plugin Marketplace Archive (`POST /v1/organizations/plugin_marketplaces/validate_archive`) in the Claude API is a JSON report with nine fields:

- `commit_sha`, `manifest_error`, `manifest_error_code` and `ref`: string or null
- `plugin_errors` and `plugin_warnings`: arrays
- `total_plugin_count`: number
- `type`: always `"plugin_marketplace_validation_report"`
- `valid`: boolean

For an uploaded archive, `ref` is null, and `commit_sha` is the unverified commit recorded in the archive's comment, or null if there is none. The report isn't stored, so nothing in it can be retrieved afterwards. The endpoint is limited to Claude Enterprise organizations; Claude Platform (Claude Console) organizations and those with HIPAA readiness enabled are excluded.